**Q: What request does the Zoom plugin's sample chat bot send to make a meeting? And what's the `type: 2` I keep seeing?**

The value `type: 2` marks a scheduled meeting. In the Zoom plugin of Anthropic's knowledge-work-plugins repository, the sample Team Chat bot creates the meeting with a POST to `https://api.zoom.us/v2/users/me/meetings`:

```javascript
const meeting = await fetch('https://api.zoom.us/v2/users/me/meetings', {
  method: 'POST',
  headers: {
    'Authorization': `Bearer ${userAccessToken}`,
    'Content-Type': 'application/json'
  },
  body: JSON.stringify({
    topic,
    type: 2, // Scheduled meeting
    start_time,
    duration
  })
});
```

Authentication is an `Authorization: Bearer` header carrying a user access token. The JSON body has four fields: `topic`, `type`, `start_time` and `duration`. Three of them, `topic`, `start_time` and `duration`, come from the meeting details extracted from the language model's response, while `type` is fixed in the code.